A runbook draft at an aquarium's IT desk says: "An automatic end of a security sign-off means that somebody edited a setting, and every control reports it." Both halves need correcting.

These endings appear in the Activity Feed of Claude's Compliance API as `org_security_control_attestation_updated` activities with the `action` value `lapsed`. An attestation is the value recorded for a control on the Security posture page. It lapses when the check result, or the control's current value, differs from the one it was saved against. The current value can change with no setting changed, for example when Anthropic rewords it, so an edit is not the only explanation.

Coverage is also partial. An attestation of a manual control never gets a `lapsed` activity, and not every change that could end an attestation produces one. A `lapsed` activity can also come later than the change behind it.